Saving a verified domain's single sign-on routing produces a Claude Compliance API record even when nothing changed. The record holds before and after lists of the identity provider connections used for sign-in by that domain's users, and matching lists correspond to a save without changes. Its type is `org_domain_sso_routing_updated`. A change to the domain's single sign-on requirement, tracked per surface, is logged as `org_domain_sso_enforcement_updated`.